**I'm migrating tools from `betaTool()` to `betaZodTool()` in the Anthropic TypeScript SDK. How much of each definition gets rewritten?**

Within the definition, only `inputSchema` changes form. Both helpers define tools for the beta tool runner, and each accepts a single object with four fields: `name`, `description`, `inputSchema` and `run`. For `betaTool()`, `inputSchema` is a JSON Schema object:

```typescript
inputSchema: {
  type: "object",
  properties: { a: { type: "number" }, b: { type: "number" } },
  required: ["a", "b"]
}
```

For `betaZodTool()`, it is a Zod schema, such as `z.object({ location: z.string() })`.

Update the import too, from `@anthropic-ai/sdk/helpers/beta/json-schema` to `@anthropic-ai/sdk/helpers/beta/zod`, and confirm that Zod is at 3.25.0 or higher. The move adds Zod validation, whereas `betaTool()` leaves Claude's input unvalidated at runtime.